**Q: We have a few alerts that everyone on the team knows to ignore. Do I have to list them in every prompt so Claude Tag doesn't report them?**

No, you can record them once for the channel. Open the channel's **Configure** page and find the **Channel instructions** field. In that field, list the alerts your team already treats as false alarms, and Claude Tag skips them in its checks. This keeps known false alarms out of the results when Claude watches monitors, meaning the automated checks in tools like Datadog or PagerDuty that fire an alert when a metric crosses a threshold. Use the Configure page of the Slack channel that receives the alerts.